The production backfill loop for the Activity Feed in Anthropic's Compliance API is driven by `has_more` and `last_id`. It begins at a stored cursor, or omits `after_id` to start from the beginning, and requests pages with `after_id=<last_id>` until `has_more` is `false`. The final `last_id` is persisted only after every page it covers has been stored.

```text
cursor = stored_cursor
loop:
  if cursor is not null:
    page = GET /v1/compliance/activities?after_id={cursor}&limit=100
  else:
    page = GET /v1/compliance/activities?limit=100
  store(page.data)
  if page.last_id is not null:
    cursor = page.last_id
  if not page.has_more: break
persist(cursor)
```